**Q: Does Claude Motion have its own separate allowance, or does it eat into my normal usage?**

It draws on your normal usage. Claude Motion, available in beta on Team and Enterprise plans, counts toward your plan's usage limits just as the rest of your work with Claude does. Keep in mind that the amount is not always comparable to a quick chat exchange: animations that are longer or more complex consume more of your limit than a typical message. If you are watching your usage, factor in the length and complexity of the animation before you ask for it.